Editing the hosts file inside the sandbox seemed like a quick way to stop a crossword-setting agent from reading answer-spoiler sites. The agent kept quoting them anyway. In Claude Managed Agents (beta header `managed-agents-2026-04-01`), `web_search` and `web_fetch` execute on Anthropic's servers, not in the sandbox.

That placement decides which environment settings matter. A self-hosted environment puts no limit on the sites these two tools reach, and neither does `unrestricted` networking. A cloud environment constrains them in one case only: under `limited` networking, its `allowed_hosts` list is applied to them as well.

The direct fix is a per-tool list on the agent toolset. Each tool needs its own entry in `configs`, shown here in Python:

```python
"configs": [
    {"name": "web_search", "blocked_domains": ["spoilers.example.com"]},
    {"name": "web_fetch", "blocked_domains": ["spoilers.example.com"]},
]
```